**Worked example: a pothole form and an asset map in GIS Cloud**

GIS Cloud is a cloud platform for geographic information system (GIS) work, available as a Claude marketplace plugin. Its MCP server, which gives Claude tools that act on a GIS Cloud account, can build Mobile Data Collection forms for field teams, import files into PostGIS tables, manage tables, datasources and bookmarks, and produce PDF and Excel reports. Two example prompts from the marketplace listing draw on these abilities.

**Field prompt.** "Create a Mobile Data Collection form for pothole inspections with severity, surface type, and photo fields, then bind it to a new layer so my crew can start collecting today."

Three things are requested: a form, a new layer, and a binding between them. The tool names `create_form`, `create_layer` and `bind_form_to_layer` match those three actions.

**Map prompt.** "Import this CSV of asset locations, put it on a new layer, and color the points by condition rating."

Here the request is an import, another new layer, and styling driven by an attribute.

**Where the user steps in.** Both prompts change the account. According to the listing, the server follows a propose-confirm model, so the user approves every write, and destructive actions are clearly flagged. Access is granted by OAuth authorization scoped to the account.

**Other tools that build or modify.** Beyond the three named above, the server offers `create_map`, `create_feature`, `create_table`, `create_table_row` and `create_bookmark` for new items, along with `add_table_columns` and `bulk_update_features` for changing existing ones.